A marketing director lets her staff hand desk work to an AI assistant and asks who answers for the result when it acts in their accounts. For Claude Cowork, Anthropic Deputy CISO Jason Clinton gives a direct reply in his CISO's guide to agentic AI: the employee at the keyboard is accountable for the outcome.

Clinton describes an agentic identity spectrum. One end is the system service account, a single-purpose identity with no human attached, such as Anthropic's incident response agent. Claude Cowork sits at the other, human operator end. The agent acts on the employee's behalf, in systems that employee authorized, and it increasingly runs in the cloud. He calls Claude Cowork's threat model straightforward, because the agent is essentially Claude Code running either locally or inside a hosted interface.